**Q: The Claude Console showed a portal.anthropic.com link right after I added a user profile for a customer we've marked for EFS. Our support lead wants to forward it. Needed?**

You can leave it unsent. That link points to the Verification Portal (https://portal.anthropic.com), and the Claude Console might display it when you add or mark a user profile. For a customer your platform marked as eligible for Enterprise Frontier Safeguards (EFS), you don't need it.

The reason is that Anthropic accepts your mark in place of its own verification. On Claude Platform, you neither create an EFS verification link for a marked customer nor send them one, so your support lead has no verification step to pass along to this customer.